A weather analytics company runs an unattended overnight pipeline on Claude Fable 5. One morning the log ends with "Shall I proceed?" and the job is unfinished. Claude Fable 5 occasionally stops early in long sessions, and here nobody is awake to type "continue." For autonomous pipelines, the fix is a system reminder:

```text
You are operating autonomously. The user is not watching in real time and cannot answer questions mid-task, so asking "Want me to…?" or "Shall I…?" will block the work. For reversible actions that follow from the original request, proceed without asking. Offering follow-ups after the task is done is fine; asking permission after already discussing with the user before doing the work is not. Before ending your turn, check your last paragraph. If it is a plan, an analysis, a question, a list of next steps, or a promise about work you have not done ("I'll…", "let me know when…"), do that work now with tool calls. End your turn only when the task is complete or you are blocked on input only the user can provide.
```

The permission to proceed covers reversible actions that follow from the original request. The final-paragraph check turns leftover plans and promises into tool calls.